**Q: I expected a sentiment tool to take text and hand back scores. In the Claude Cookbook's "Tool choice" notebook it seems backwards. Where do the scores come from?**

Claude supplies them. The notebook (published May 15, 2024, running `claude-haiku-5-5` on the Claude API) does sentiment analysis through the tool's `input_schema`, the part of a tool definition that describes its arguments. The `print_sentiment_scores` tool has three required properties of type `"number"`: `positive_score`, `negative_score` and `neutral_score`. Each is described as ranging from 0.0 to 1.0. One of them looks like this:

```python
"positive_score": {
    "type": "number",
    "description": "The positive sentiment score, ranging from 0.0 to 1.0.",
},
```

Claude fills in the three values when it calls the tool. For a tweet about an incredible meal, `claude-haiku-5-5` produced the input `{'positive_score': 0.95, 'negative_score': 0.02, 'neutral_score': 0.03}`.